**Is Claude for Financial Services only for hedge funds?**

I work in corporate finance at a manufacturing company. A colleague said this offering is strictly for people on the buy side, so I shouldn't bother. True?

**Answer:** Your colleague has it too narrow. Claude for Financial Services is aimed at professionals who work with financial data and investment analysis, and corporate finance teams are one of the named audiences. The others are investment analysts at private equity firms and hedge funds, investment banking analysts, and portfolio managers and asset managers. Hedge fund analysts are included, but they are one group among several, and a corporate finance team like yours is squarely among the intended users.